An immunologist measures cytokines by antibody-based assay on two platforms and wants to know whether both sets of results have a dedicated parser.

For ELISA and immunoassay work, the instrument-data-to-allotrope skill, part of Anthropic's Bio-Research plugin, lists four native parsers in the allotropy library, each with a Vendor enum value that identifies it in code. MSD Discovery Workbench is `MSD_WORKBENCH` and reads .txt. MSD Methodical Mind is `METHODICAL_MIND` and reads .xlsx; its identifier carries no MSD prefix. The remaining two also appear in the skill's plate reader list under the same identifiers: Molecular Devices SoftMax Pro is `MOLDEV_SOFTMAX_PRO` with .txt, and BMG MARS is `BMG_MARS` with .csv or .txt. If she exports .txt from Discovery Workbench and .txt from SoftMax Pro, both files match a listed native parser.